Claude Cookbooks (anthropics/claude-cookbooks) sets three rules for notebooks in its CLAUDE.md. Outputs stay in the notebooks, which is intentional and serves demonstration. Each notebook covers one concept. Contributors also test that every notebook runs from top to bottom without errors.

These three points are grouped together as the fourth of the repository's Key Rules.